Overnight, a small game studio runs an agent that ports its engine's build scripts and writes up what changed. The developer wants a model suited to jobs that last this long, but she has already tuned how much the model thinks and when it must call tools, and she doesn't want to rewrite those request fields.

Claude Opus 5.6, model ID `claude-opus-5-6`, is built for long-running agentic coding and knowledge work. It accepts the same thinking, effort, and tool choice settings as Claude Opus 5.5, so those fields stay valid after the switch. Other changes can still break code written for Claude Opus 5.5, including data retention, structured outputs, and MCP server names. She can have Claude check first:

```text
/claude-api list what breaks moving to claude-opus-5-6. Don’t edit code.
```

On a cloud platform, she should first confirm that platform's model ID and setup.